A form in a construction-estimating tool's back office has a box for each Claude traffic cap. Staff can type a number, tick "use company default", or leave a row untouched. The developer has to turn those three choices into a request.

They map directly onto the `limits` array that the Claude Rate Limits API takes at `POST /v1/organizations/workspaces/{workspace_id}/rate_limits/{rate_limit_id}`, called with Admin API credentials. A typed number becomes an integer `value`, zero or greater, and stores an override (a workspace-specific limit). The ticked box becomes `null`, which clears the override. An untouched row is left out, and that limiter type keeps its current value.

```json
{
  "limits": [
    { "type": "requests_per_minute", "value": 1500 },
    { "type": "output_tokens_per_minute", "value": null }
  ]
}
```

The array needs at least one entry, so an unchanged form should send nothing. Each entry must name a different limiter type. The call isn't available on Claude Platform on AWS.